During a busy week, a backend developer finds that a newly offered Claude capability works smoothly on Monday and less predictably on Wednesday. His other Claude tools behave as usual, so he starts hunting for a fault in his own setup.

Before digging further, he should look at the capability's label. Claude features marked beta or research preview are offered before general availability, and their performance and reliability may vary. The reason is that they have not gone through the same level of polish as generally available features. If the capability carries either label, uneven results are something Anthropic tells users to keep in mind. He can allow for that variation in how he depends on the feature, and he can describe what he saw to Anthropic's Support team as feedback.